**Q: We're a small team and the memory store is scoped to our own workspace, so is it really a problem to drop a database password in there for the agent to reuse?**

It is a problem regardless of team size. Never store credentials, API keys or tokens in a Claude Managed Agents memory store (public beta, header `agent-memory-2026-07-22`). Memories are text documents that persist across sessions and are returned verbatim into future contexts. A password written once is replayed into every later session that mounts the store.

Put secrets in vault `environment_variable` credentials instead, and keep the memory store for things like preferences and project context. If the password is already in the store, delete that memory and redact the affected memory versions, the immutable snapshots created on each change.